"Who do we pay" is a question that a company using Wingspan can ask Claude about its contractors. Related questions concern which contractors have not finished their onboarding paperwork and which licenses the contractors share. Finding, filtering and inspecting contractors in this way is the work of one component in the Wingspan plugin for Claude, named finding-contractors.